**Does Claude Sonnet 5.6 treat "avoid bullet points" as a loose hint?**

*I've always left a rule against lists in my prompt, figuring the model would still use one when it made sense. Now I'm generating checklists with Claude Sonnet 5.6. Can the rule stay?*

Remove it. Claude Sonnet 5.6 follows formatting instructions very closely, so don't count on it to look past a rule against lists. If you want lists in its output, take out the prompt rules that forbid them.

Search your prompt for lines such as "DO NOT use ordered lists (1. ...) or unordered lists (*)" or "NEVER output a series of overly short bullet points," which are typical of strict prompts for minimizing Markdown. Depending on the model, prompts like that can suppress structure the content needs, and a checklist depends on exactly that structure.